A game studio's tools lead, Marcus, is scheduling a language migration of the studio's asset pipeline. He knows some commands must be off limits to his agents, but he needs to know when those blocks go on and when they matter again.

The Claude Code Migration Kit gives a schedule for its deny rules, the command blocks in `settings.json`. The human installs the file as `.claude/settings.json` before prompt 03, because Step 2's pilot needs the denies live. They stay active through Step 4, which is prompt 05. The test denies are then re-activated for Step 6's fix loops, where fixer agents read failure evidence and only the build daemon re-runs tests.

Marcus puts three entries on his plan: install before prompt 03, leave the rules on through prompt 05, and turn the test denies back on for Step 6.